"Every few tool calls, give the user a one-line update on where things stand." is a system prompt sentence for Claude Fable 5.2. It serves as the fallback in two situations: the harness cannot add progress reminders, or the platform lacks mid-conversation system messages. When Anthropic tested it on workflow automation tasks, it cut most of the long silent stretches.